Renée's manufacturing company gets provider credentials from a small tool installed on each workstation. Today, staff run it and copy the output by hand. She wants Claude Desktop to fetch the credential itself.

In the Enterprise Admin Console, which hosts Claude Desktop 3P configuration, the **Helper script** option in **Credential kind** on the **Connection** page is for a credential from a tool on the device. The console stores the script's path, not the script, and the script runs under the user's operating-system account. Renée installs it on every device in a folder only administrators can change, for example `C:\Program Files\Corp\cred-helper.cmd` on Windows.

Availability depends on the provider, as it does for two other kinds. **Identity provider sign-in (OIDC)** suits, for example, Amazon Bedrock behind an authenticating proxy. **Cloud vendor profile** is an AWS profile or Google Cloud credentials file deployed to each device.